The study profile of the law-student plugin in Anthropic's claude-for-legal repository is the file `~/.claude/plugins/config/claude-for-legal/law-student/CLAUDE.md`. The plugin's README describes it as not static: it improves as the plugin is used. Skills tell the student when an output relied on a default that should be tuned. There are three ways to update the profile: re-run setup, edit the file directly, or tell a skill to record a new position.